Tom teaches a coding workshop and installed a plugin that brings its own tool server. He inspects that server from the command line to show students how it launches, but the launch details no longer print.

This is intended. Claude Code 2.1.285 changed `claude mcp get`, the command that displays an MCP server's details, for one group of servers: stdio MCP servers provided by plugins. A stdio server is one that communicates over standard input and output. For these servers the command now hides three things:

- the command
- the arguments
- the environment values

The names of the environment variables are still shown. Tom can therefore point out which variables the plugin's server uses, but the output of `claude mcp get` won't give him their values or the command line that starts it.